**Q: How will I know when a Cowork task is done? Do I have to keep checking?**

There's no need to watch it. When Claude finishes a Claude Cowork task, you get a notification on your phone. The same happens when Claude needs your input partway through.

For Cowork in the cloud, where sessions follow your Claude account, you can then open that session from another surface to answer Claude's question, redirect the work, or pick up the finished output. Doing that in Claude for iOS or Android requires Cowork on mobile, which is available on Pro, Max, Ultra and Team plans (in beta on Team), and on Enterprise plans when an owner enables it.